The kiosk at a ferry terminal answers travelers' questions through the Claude API and is supposed to give up after a fixed time. Its maintainer finds that a failed call near the cutoff sleeps, tries again, and overshoots.

Retries have to respect the deadline. In the Claude Cookbook on latency optimization, the Python helper `timed_stream()` sends one streamed request and takes an optional `deadline`, a `time.perf_counter()` reading. When a deadline is set, a timeout (`anthropic.APITimeoutError` or `httpx2.TimeoutException`) or an already passed deadline raises `TimeoutError` with no retry. For errors that would otherwise be retried, the helper also skips the retry when the 10-second wait between tries would not fit before the deadline. These lines run inside its `except Exception as e:` block:

```python
timed_out = isinstance(e, (anthropic.APITimeoutError, httpx2.TimeoutException))
if deadline is not None and (timed_out or time.perf_counter() >= deadline):
    raise TimeoutError from None
# after confirming that the error is one to retry:
if deadline is not None and time.perf_counter() + 10 >= deadline:
    raise TimeoutError from None
time.sleep(10)
```